**Decision guide: picking a coordination pattern for several agents**

These questions draw on Anthropic's guide "Building Effective AI Agents," which says multi-agent systems are organized around two fundamental coordination concepts, centralized and decentralized, each suited to different coordination challenges and use cases.

**Is the task worth the tokens?** Multi-agent systems use significantly more tokens than single interactions. In discussing hierarchical systems, where a supervisor agent directs specialists, the guide argues that the performance gains justify the expense for high-value, complex tasks that need specialized knowledge or exceed what a single agent's context can hold.

**Where should coordination come from?** A hierarchical system imposes it from a central authority. In a collaborative system it emerges from interactions among autonomous, specialized agents, which share information and coordinate actions in real time to achieve more than any of them could alone.

**If there is a supervisor, how much should it do?** Three hierarchical variations balance coordination overhead against response quality in different ways:

- *Full orchestration* keeps complete supervisory control over user interactions and task execution.
- *Routing-focused* implementations specialize in delegation decisions, potentially handing user communication to specialist agents.
- *Hybrid coordination* involves supervisors selectively, based on task complexity.

**Must it be one pattern only?** No. The guide frames the core distinction as one of coordination philosophy: centralized control, distributed autonomy, or the structured orchestration that agentic workflows supply for multi-step processes. It reports that organizations frequently combine these patterns to build solutions matching their specific business requirements.